**One history, two readers**

Consider a four-turn Claude API history in which Claude Fable 5.1 answered every turn except one, which an older model handled. What gets read depends on who receives it. The older model keeps its own `thinking` block, and precisely the Claude Fable 5.1 blocks are dropped for that call. Claude Fable 5.1 reads all of them, whether created before the detour, during it or after the return. No reasoning is lost overall, so long as the client has not removed or altered anything in the history. This pattern is known as a round trip.